Jonas has a Python agent running on Sonnet and wants it to be able to ask Opus for help without writing his own handoff logic. The Claude API advisor tool does this: the cheaper driver model gets a more capable model to consult. Setup takes a tool definition, an addition to the tools list and a beta flag. The Claude Cookbook cost optimization guide (August 9, 2026) writes it this way:

```python
advisor = {"type": "advisor_20260301", "name": "advisor", "model": OPUS}

partial(
    adjudicate,
    model=model,
    effort=effort,
    cache=True,
    tools=TOOLS + [advisor],
    betas=["advisor-tool-2026-03-01"],
)
```

In the definition, `model` names the advisor, and `OPUS` is the notebook's constant for its Opus model. `adjudicate` is the notebook's own agent function, its `model` argument is the driver, and `TOOLS` holds the driver's existing tools. Once the advisor is available, the driver decides when to consult it.